Matching a tool search failure to its code in the Claude API works from the cause. Too many search operations for the rate limit gives `too_many_requests`. A regex that is malformed, or longer than 200 characters, counts as invalid search input and gives `invalid_tool_input`. A search that couldn't run, because of a timeout or because the service was down, gives `unavailable`. The API also defines `execution_time_exceeded`, which sounds like the timeout case but isn't returned by the tool search tool. All four are values of the `error_code` field in tool search results.